A data scientist wants her TypeScript Agent SDK agent to add an explanatory paragraph to a Jupyter notebook. So far she has copied the agent's text from chat and pasted it into cells herself.

The built-in `NotebookEdit` tool edits cells in Jupyter notebook files directly. Its input type, `NotebookEditInput`, requires two strings: `notebook_path` and `new_source`. Three fields are optional: the string `cell_id`, `cell_type` (either `"code"` or `"markdown"`), and `edit_mode` (`"replace"`, `"insert"` or `"delete"`).

An input that inserts her paragraph as a Markdown cell looks like this:

```json
{
  "notebook_path": "/work/churn.ipynb",
  "new_source": "This notebook estimates monthly churn.",
  "cell_type": "markdown",
  "edit_mode": "insert"
}
```

The path field is named `notebook_path`, unlike the `file_path` used by `Read`, `Edit` and `Write`. The type marks `new_source` as required regardless of the `edit_mode` value.